**Q: I want a community skill to stop running for now, but I may turn it back on later and I'd hate to lose its configuration. Is uninstalling it in Legal Builder Hub my only option?**

It isn't. The Legal Builder Hub plugin in claude-for-legal has a separate command for that situation:

```
/legal-builder-hub:disable
```

The `uninstall` skill tells Claude to suggest this command instead whenever a user wants to stop a skill from running but keep its files. Re-enabling the skill later and preserving its configuration are the two example reasons it gives, and both match your case. Uninstalling deletes files and is intended for full removal. The detailed disable and re-enable workflows are kept in the `skill-manager` reference skill.